**`requires_action` replaces the reason of a non-budget stop**

`requires_action` marks an idle thread with a call that waits on you. When it follows a stop other than the budget in Claude Managed Agents (beta) with async tools, it takes the place of the stop's reason for good: no later idle event carries that reason. A subagent's thread doesn't terminate in this case, and the agent can continue after your answer or message. The budget differs. Once you answer, the script continues or the server ends it, and `budget_reached` follows when no script is open.